Priya teaches evening coding classes and is demonstrating a Zoom chat bot running on her laptop. It worked at the start of the session, but after the break the bot stopped receiving anything, and her terminal says "ngrok session expired".

ngrok is the tool that gives her local server a public URL for Zoom's webhooks. The Team Chat troubleshooting guide in the partner-built Zoom plugin for Claude (in the anthropics/knowledge-work-plugins repository) attributes this error to free ngrok URLs expiring after 2 hours.

The short-term fix has two steps. Priya restarts ngrok, then updates the Bot Endpoint URL in Zoom Marketplace so that it matches the ngrok URL:

```bash
ngrok http 4000
```

For the long term, the guide gives two options: a paid ngrok plan, or deploying the bot to production.